A documentation-site generator needs an agent with both GitHub access and the platform's own tools. The developer assumed she had to pick one and planned two agents passing notes.

One agent in Claude Managed Agents can hold both. `addTool` is called once for the built-in toolset, `BetaManagedAgentsAgentToolset20260401Params`, and once for the MCP toolset, the tools of an external server. The built-in toolset's default permission policy is set through `defaultConfig`, here to `BetaManagedAgentsAutoPolicy`. In the Java SDK (`beta()` namespace):

```java
var agent = client.beta().agents().create(AgentCreateParams.builder()
    .name("Docs Helper")
    .model(BetaManagedAgentsModel.of("claude-opus-5-6"))
    .addMcpServer(BetaManagedAgentsUrlMcpServerParams.builder()
        .name("github")
        .url("https://api.githubcopilot.com/mcp/")
        .build())
    .addTool(BetaManagedAgentsAgentToolset20260401Params.builder()
        .defaultConfig(BetaManagedAgentsAgentToolsetDefaultConfigParams.builder()
            .permissionPolicy(BetaManagedAgentsAutoPolicy.builder().build())
            .build())
        .addConfig(BetaManagedAgentsWebFetchToolConfigParams.builder().enabled(false).build())
        .addConfig(BetaManagedAgentsWebSearchToolConfigParams.builder().enabled(false).build())
        .build())
    .addTool(BetaManagedAgentsMcpToolsetParams.builder()
        .mcpServerName("github")
        .build())
    .build());
```

The two `addConfig` lines switch off the web tools, which this job does not need.